**Q: Once a workspace has a safety data bucket, older flagged messages become readable through the Safety Cases API too, right?**

Don't rely on that. A message that you sent before the workspace started using its safety data bucket may stay unreadable.

On Claude Platform on AWS or Claude Models on Google Cloud (Anthropic managed), that timing is a possible cause of a lasting 404 on the read. On Claude Platform on AWS, such a message can also keep returning 503.

Compare when the message was sent with when the workspace started using the bucket. If the read still fails after you try again later, investigate another way: look for the Transcript in the Case bucket, if the workspace has one, or use your own logs.